`data.type` holds the event name in a user profile webhook event from the Claude API's organization webhooks beta, while the top-level `type` is `event`. Delivery of these events isn't live, but their format looks like this:

```json
{
  "type": "event",
  "id": "whe_4f2a9c1e7b3d5a8f0e6c2b9d1a7f3e5c",
  "created_at": "2026-10-15T17:02:41Z",
  "data": {
    "type": "user_profile.enforcement_action_opened",
    "id": "uprof_011CZkZCu8hGbp5mYRQgUmz9",
    "enforcement_action_id": "enac_011CZkZEq4TnWb7xLfRgPm2v",
    "organization_id": "org_011CZkZBj9RsYd3wNcHvKq6t"
  }
}
```

Here `data.id` is the profile's ID and `data.enforcement_action_id` is the ID of the restriction or ban.